File preloading affects the cost of Claude's code execution tool. Files included in an API request are preloaded onto the container, and for that reason execution time is billed even when the tool is never called. The rule holds when code execution is billed by execution time, which is the case for requests that include neither `web_search_20260209` (or later) nor `web_fetch_20260209` (or later).